A contractor's client-issued Windows laptop has to stay on WSL1, so converting his Linux distribution to WSL2 is off the table. Running `claude` there fails with `cannot execute binary file: Exec format error`, a known regression (GitHub issue #38788) in which WSL1's loader can't handle the program headers of the Claude Code native binary.

He can still use Claude Code by invoking the binary through the dynamic linker. Inside WSL, he adds this function to `~/.bashrc`, changing the path if his home directory differs:

```bash
claude() {
  /lib64/ld-linux-x86-64.so.2 "$(readlink -f "$HOME/.local/bin/claude")" "$@"
}
```

Next he runs `source ~/.bashrc` and tries `claude` again. The function passes the Claude Code binary and his arguments to the linker. For anyone free to switch, the cleanest fix remains running `wsl --set-version <DistroName> 2` from PowerShell.